An IT administrator at a design agency has configured Claude Code for the whole staff, and employees like to add plugins of their own. He asks whether a plugin that one person installs could reach the rules the company set.

The `sec-default` mod addresses this. A mod is a Claude Code plugin whose behaviour lives in a hooks module, and `sec-default` is one of the seven that ship inside Claude Code. Where it is seated, it keeps six things belonging to the organization out of reach of the plugins a person installs: classic hooks, prompt content, managed settings, tool policy, permission rules and pinned environment. It also keeps those plugins from running the model's call before that call is allowed. The administrator can read the implementation in `mods/sec-default` in the anthropics/claude-code repository.